**Per-model dashboard, streamed calls, fallback on. Simplest way to credit the right model?**

One variable is enough. Server-side fallback, the Claude API beta (header `server-side-fallback-2026-07-01`) that retries refused requests on another model in the same call, reports the model in two places. Seed the variable with `message.model` from the `message_start` event, then replace it with `to.model` whenever a content block of type `fallback` starts. In Python:

```python
model = None
for event in stream:
    if event.type == "message_start":
        model = event.message.model
    elif event.type == "content_block_start":
        if event.content_block.type == "fallback":
            model = event.content_block.to.model
```

When the stream finishes, `model` holds the model that answered. The exception is a stop reason of `refusal`: no model answered in that case, so credit none and discard the text.